A volunteer maintaining a bird-count tally tool has an API key left over from the quickstart and a free evening. The cURL example he found reads an access token, and he wonders if his key is useless for starting an agent on his own server.

His key is fine. Creating a Claude Managed Agents session (beta) for a self-hosted sandbox doesn't require a Workload Identity Federation access token, the kind obtained by exchanging a workload's identity token. That token is one option, and the Claude API accepts other credentials too, such as an API key.

The rest of the job doesn't change with the credential. He creates the session with the tally sheet's S3 path in `metadata`, and his spawn script stages the file, since Anthropic doesn't mount it. The API key serves the creation request and isn't forwarded into the sandbox, where the agent's commands can read the worker's environment variables.